A technical writer wants Claude to put both a system diagram and a written overview on a Miro board, and she is curious which of the connector's functions handle each. The Miro connector for Claude lists its tools by name on its marketplace page. Two are diagram tools and three are doc tools:

```
diagram_create
diagram_get_dsl
doc_create
doc_get
doc_update
```

The diagram pair, `diagram_create` and `diagram_get_dsl`, sits behind the listing's promise to turn a prompt, PR or spec into architecture, sequence-flow, ERD or user-journey diagrams on the canvas. The doc trio, `doc_create`, `doc_get` and `doc_update`, covers the docs that the Miro connector lets Claude include on boards. She can ask Claude for both the diagram and the overview on the same board.